Black Diamond is a plugin listed in the Claude marketplace, where it is described as supplying client, portfolio, and performance data for advisors. Its listing says the plugin connects Claude to Black Diamond so that a user can get answers from their own data in plain language. The listing also states that this works without switching screens or running manual lookups.